The chief technology officer of a security vendor has read Anthropic's list of controls and wants to freeze the engineering roadmap. An engineer asks whether that list is all the company will be held to.

It may not be. The Anthropic Cyber Defender Program Requirements, which cover organizations approved through the Cyber Verification Program (CVP) to offer managed services or constrained products, add a step for a Constrained Offering (a constrained product) at the Specialized Access tier. That offering requires a formal review for productizing with Specialized Access capability, and the vendor must satisfy any added requirements that Anthropic sends in writing. Specialized Access sits above Defense Access, so the product is an Offensive Constrained Offering, with additional requirements that vary by product. Anthropic delivers them before it issues the Offering Approval, so the roadmap needs room for them. This holds under version 1.0, effective November 16, 2026.